The `/pdf-viewer:open` command in the PDF Viewer plugin (Anthropic's anthropics/knowledge-work-plugins repository) gives Claude two tools to choose between at the start. If the user supplies a URL or a file path, Claude is told to call `display_pdf` with it, which shows the document in the viewer. If no path is given, Claude is told to call `list_pdfs` first, so that the available documents are shown to the user.